**Decision guide: choosing a skill in the Attribution PPC & Organic - Automations.app plugin**

The Claude marketplace lists Attribution PPC & Organic - Automations.app as a plugin of 16 read-only skills. They span paid and organic acquisition, attribution models, tracking QA, reporting reconciliation, incrementality and channel investment. The listing pairs skills with a primary task, so the choice starts from the main question being asked. Three of those pairings follow.

**If the question is whether brand ads and unpaid search results overlap,** the match is `attribution-brand-cannibalization`, the skill for overlap between brand PPC (pay-per-click) and organic search. It works from approved query classification and aggregated keyword reports to separate brand paid search intent from organic search intent. Queries in unknown buckets stay there, because the skill preserves those buckets.

**If the question is how long conversions take and how mature a cohort is,** the match is `attribution-conversion-lag`. A cohort is a group followed together over time. This skill picks either an acquisition date basis or a conversion date basis and keeps it consistent. Its estimate of maturation has a stated limit: it draws only on comparable historical cohorts that are available.

**If the deliverable is an attribution executive summary,** the match is `attribution-executive-readout`. It sets an order for the content. A description of what changed in independently deduplicated business outcomes comes first, and source-attributed credit, the credit assigned to particular sources, is shown separately.